A smart-home assistant on `claude-haiku-5-5` gains a garage-door tool when the owner pairs a new device mid-chat. After the history is condensed, the tool is gone.

The app added it through a mid-conversation `role: "system"` message, which compaction on the Claude API (beta, header `compact-2026-09-04`) summarized. Such tool changes can be carried across in three steps:

1. Send the `inline-tools-2026-09-15` beta header on the compaction request, so the returned block records the changes in a `tool_changes` field.
2. Return the block unmodified. The API applies the recorded changes on each request that includes it.
3. Include that same header on every request carrying the block.

A block without `tool_changes` is still accepted, but the API applies nothing. In that case the app states the change again, in a `role: "system"` message directly after its next new `user` message.